**Network access levels and package installs in Claude Code setup scripts**

The network access level of a Claude Code cloud environment sets the internet access that its cloud sessions get. It is a common reason for a failed setup script, because a package install fails when its registry isn't in the access level. **Limited** with **Allow package managers** checked covers most package managers, though "most" doesn't mean every one. **None** blocks the public registries of package managers, so an install from a public registry in the setup script fails at that level.